Claude Fable 5.1 carries the lifecycle status Active (legacy) on Claude Platform. The model can still be used, although Claude Fable 5.2 has become the current Fable model. Its retirement is set for no sooner than September 1, 2027. That date marks the earliest point at which Claude Fable 5.1 could be retired, not a fixed shutdown day.